An IT lead at a logistics company assumed that every engineer driving Claude Code from a browser would have to prove they were present at least every 18 hours. One engineer mentions working through a whole weekend without a single fingerprint prompt.

This can happen under Trusted Devices for Claude Code Remote Control. Normally the member's sign-in must be no more than 18 hours old, refreshed by signing in again or by Face ID, Touch ID, Windows Hello, or a passkey. A device-bound sign-in is the exception. Browsers such as Chrome can tie the sign-in to a key on the computer through Device Bound Session Credentials (DBSC), and when claude.ai accepts that key, the member can keep working past 18 hours without confirming presence.

The IT lead should note the limit: the key shows which computer is connecting, but it doesn't show who is using that computer.